**Delete Skill Version on Google Cloud (Anthropic managed)**

Delete Skill Version on Google Cloud (Anthropic managed) deletes one version of a Claude skill through `claude.googleapis.com`. The URL contains the Google Cloud project, the `global` location and the workspace ID, followed by `/invoke` and the skill version path. A gcloud access token in the `Authorization` header authenticates the request.

```bash
curl https://claude.googleapis.com/v1/projects/$ANTHROPIC_GOOGLE_CLOUD_PROJECT/locations/global/workspaces/$ANTHROPIC_GOOGLE_CLOUD_WORKSPACE_ID/invoke/v1/skills/$SKILL_ID/versions/$VERSION \
    -X DELETE \
    -H 'anthropic-version: 2026-10-21' \
    -H "Authorization: Bearer $(gcloud auth application-default print-access-token)"
```